# Design note: web lookups across interactive, scripted and cloud Claude Code runs

**Context.** Our release-notes job has Claude Code consult a vendor's site, `example.com`, through WebFetch, its tool for looking things up on web pages. The same prompt runs in developers' terminals, in a script via `claude -p`, and in cloud sessions, and it behaved differently in each.

**Terminal and VS Code.** These sessions start in auto mode by default, where a classifier reviews the fetch and may block it. No prompt shows unless an `ask` rule matches the domain. Developers who switch to Manual or `acceptEdits` mode are asked for permission. After a silent block in auto mode, the fix is an allow rule. If the classifier did the blocking, a developer can also open `/permissions` in the terminal and approve the fetch under the **Recently blocked** tab, which lets Claude retry.

**Scripts.** Runs through `claude -p` or the Agent SDK start in Manual mode, and any call that needs approval is denied. The options are an allow rule or starting in auto mode.

**Cloud sessions.** If the network blocks the domain, an allow rule alone won't help. The domain also has to be added to the cloud environment's network access.

**Decision.** We add one allow rule to the settings file and add the domain to the cloud environment:

```json
{
  "permissions": {
    "allow": ["WebFetch(domain:example.com)"]
  }
}
```

**Time limit.** WebFetch abandons a download after five minutes. We keep that default, and `CLAUDE_CODE_WEBFETCH_DEADLINE_MS` is the variable to set if the vendor's pages need longer.